**How the contract-review skill handles multiple matches**

The contract-review skill in Anthropic's Small Business plugin gives Claude instructions for the results of its Gmail search for contract attachments. If multiple candidates match, Claude is to present a short list with three details for each email: subject, sender and date. The skill also tells Claude to ask the user to confirm which one is meant, and to do so before downloading.